Application tokens join an AWS request for Amazon Bedrock zero data retention (ZDR) access to the Anthropic Verification Portal. In the console, you click **Generate token** after requesting access on the **Zero Data Retention for Platforms** card, then paste the token when the portal asks. With the AWS CLI, the response carries it as `applicationToken`, and you place it in this link:

```text
https://portal.anthropic.com/partner-login/aws#applicationToken=<application token>
```

Treat the link as a secret when sending it to the admin. Include the AWS account ID, the organization to sign in to, and the instructions for linking the account.